**Getting `400` on a Claude Tag Bundle attach for our incident channel. Detach fails the same way. Why?**

Check whether an on-call setup is involved. The Claude Tag API (beta, Claude Enterprise organizations only) answers both attach and detach requests with `400` in two on-call cases. The first is when the Bundle in the request is the on-call Bundle. The second is when the Slack channel or workspace is one that an on-call setup manages, whichever Bundle you name. If your incident channel is managed by an on-call setup, that explains why both requests are refused. A script that loops over many channels should skip such channels and leave the on-call Bundle out.